**Q: Our Zoom Video SDK web calls range from two people to a few dozen. How should resolution change with the size of the call?**

The Zoom plugin for Claude offers an example strategy in its video-rendering guide. A spotlighted or active speaker gets `Video_720P`. Otherwise, up to 4 participants get `Video_360P`, up to 9 get `Video_180P`, and larger meetings get `Video_90P` thumbnails:

```javascript
function getQualityForLayout(totalParticipants, isSpotlight = false) {
  if (isSpotlight) {
    return VideoQuality.Video_720P;
  }
  if (totalParticipants <= 4) {
    return VideoQuality.Video_360P;
  }
  if (totalParticipants <= 9) {
    return VideoQuality.Video_180P;
  }
  return VideoQuality.Video_90P;
}
```

The spotlight check comes first, so the speaker gets 720P whatever the headcount. By this function, a six-person call uses 180P tiles and a twelve-person call uses 90P. HD video such as 720P requires `webrtc: true` at `client.init()`.